Sometimes a Claude API response carries a property that the Anthropic Python SDK's typed models don't document. Such a value is still reachable from Python. When you know its name, use ordinary attribute access on the response object, as in `response.unknown_prop`, where `unknown_prop` is a placeholder name. When you want to see all of the undocumented properties together, the Pydantic model gathers them into one dictionary, which you get from `response.model_extra`.

```python
extras = response.model_extra  # dict of the extra fields
```